**Q: We have a growing pile of MCP servers and want something in the middle to route connections to them. Does the MCP Extension Support Matrix name any products like that?**

Yes, it names four. Under "Platforms and gateways", its category for platforms that manage or route connections between Model Context Protocol (MCP) clients and servers, the matrix lists:

- Archestra.AI (www.archestra.ai)
- agentgateway (agentgateway.dev)
- ToolHive (github.com/stacklok/toolhive)
- Kody (kody.codes)

Each has a row covering the six official extensions: MCP Apps, OAuth Client Credentials, Enterprise-Managed Authorization, Skills over MCP, Tasks and Events. The community maintains the list, and anyone who spots an inaccuracy or wants to add information can submit a pull request.